**Q: When Claude reranks search hits in the Cookbook's RAG example, does it read every retrieved document in full?**

It sees only summaries. In the Claude Cookbook guide "Retrieval augmented generation" (July 2, 2024), the Python function `rerank_results(query, results, k=5)` gives Claude (`claude-haiku-5-5`) the query plus one summary per retrieved document. Each summary is prefixed with its index number in square brackets:

```python
summaries = []
for i, result in enumerate(results):
    summary = f"[{i}] Document Summary: {result['metadata']['summary']}"
    summaries.append(summary)
joined_summaries = "\n\n".join(summaries)
```

The summaries are joined with blank lines between them, and the joined string is placed inside `<documents>` tags in the prompt. The bracketed index is what Claude later returns to identify the documents that it selected.